Attesting to `allowed_invite_domains` in claude.ai Security posture does not earn it a rating. An attestation is a person's recorded statement about a control, and this control shows `descriptive` with or without one. That result alone does not reveal the reason, since a control that could not be read or does not apply receives it too. For `allowed_invite_domains`, the reason is its kind: it is an information-only control, reported with no recommended value.